**I'm counting how often our Smart Reports get opened using `claude_insights_report_viewed` from the Claude Compliance API. Does that one type catch every view?**

It catches only part of them. A Smart Report, an aggregate analysis of the organization's usage, has two renderings, and `GET /v1/compliance/activities` logs them under different types.

`claude_insights_report_viewed` covers viewing or downloading a report in its default rendering, which identifies no member of the organization. Viewing or downloading the rendering that attributes findings to individual members is recorded as `claude_insights_report_attribution_viewed` instead. For a count across both renderings, include both types in `activity_types[]`. Be aware that the attribution type also covers inspecting a listed session from the attributed rendering and an admin being shown which members a recommendation suggests.